The `schedule` parameter of the Claude API's Update Deployment endpoint (`POST /v1/deployments/{deployment_id}`, beta) holds the cron schedule of a Claude Managed Agents deployment. Whatever is sent is a full replacement of the existing schedule, not a merge with it. Leaving the parameter out preserves the current schedule. Sending null clears it and reverts the deployment to manual-only:

```json
{"schedule": null}
```